To tell whether a server-run call in a Claude API response is done, search that response for a result block that answers it. Without one, the call is incomplete and its output is still to come. In a turn where Claude also called your tools, continue by returning nothing but your `tool_result` blocks and reusing the original `tools`; dropping a waiting `web_fetch` causes a 400 ending ``but no `web_fetch` tool was provided``. The incomplete call is a `server_tool_use` block with no paired result.